**Stream first, then send: ordering for Python previews**

Order matters when a Python client wants live text from a Claude Managed Agents (beta) session, since a connection opened after a model request started gets no deltas for that in-flight event. The client therefore connects before it sends its prompt with `client.beta.sessions.events.send`, and it reads with `for event in stream` afterward. The connection receives previews because `client.beta.sessions.events.stream` was called with `event_deltas=["agent.message"]`.

```python
with client.beta.sessions.events.stream(
    session.id, event_deltas=["agent.message"]
) as stream:
    client.beta.sessions.events.send(
        session.id,
        events=[
            {
                "type": "user.message",
                "content": [{"type": "text", "text": "Explain the build script."}],
            },
        ],
    )
    for event in stream:
        if event.type == "event_delta":
            print(event.delta.content.text, end="")
        elif event.type == "session.status_idle":
            break
```